A developer who wants a list of Zoom Revenue Accelerator API endpoints, one that mirrors the official OpenAPI document on Zoom API Hub for that product area, can find it inside a Claude plugin. The partner-built Zoom plugin, which helps plan, build and debug Zoom integrations, lives in Anthropic's anthropics/knowledge-work-plugins repository on GitHub. Among the references of its rest-api skill, the endpoint inventory for Revenue Accelerator is the file named `revenue-accelerator.md`.